A program coordinator at a coding bootcamp is tired of sorting people into small groups by hand and asks a developer whether the server can do it. According to the breakout room guide in the Zoom plugin for Claude, breakout rooms can be created and managed from an app's backend through the Zoom REST API, and creating them requires the `meeting:write` scope. The guide's example looks like this:

```javascript
const response = await axios.post(
  `https://api.zoom.us/v2/meetings/${meetingId}/batch_registrants`,
  {
    rooms: [
      { name: 'Room 1', participants: ['user1@example.com'] },
      { name: 'Room 2', participants: ['user2@example.com'] }
    ]
  },
  { headers: { 'Authorization': `Bearer ${accessToken}` } }
);
```

The body is a `rooms` array in which each object has a `name` and a `participants` list of email addresses. The access token travels in the `Authorization` header with the `Bearer` prefix.